The form-filling workflow of the view-pdf skill, in Anthropic's pdf-viewer plugin, differs from headless form tools by giving live visual feedback. It also handles cryptic or unnamed fields whose labels are printed on the page rather than stored in field metadata. Claude is told to inspect the `formFields` returned by `display_pdf`. If names are cryptic, it uses `get_screenshot` to match bounding boxes to visual labels. It asks for values by those labels or infers them from context, then runs `fill_form` and `get_screenshot`. The user confirms or edits directly in the viewer.